**We're drafting team conventions for how we attach files to Claude agent sessions. Any rules on the format of the destination path?**

Two are worth writing down for Claude Managed Agents, which is in beta. First, `mount_path`, the field that says where an uploaded file lands in the session's sandbox, should be absolute: begin it with `/`, as in `/inputs/2024/orders.csv`. Second, nobody needs to prepare folders in advance, because any parent directories in the path are created automatically.

```python
resources = [
    {"type": "file", "file_id": "file_abc123", "mount_path": "/inputs/2024/orders.csv"},
]
```

Add a reminder that the leading slash does not point at the sandbox's root. Paths sit under the uploads directory, so this Python example places the file at `/mnt/session/uploads/inputs/2024/orders.csv`.